`piiMask` is the Zoom Cobrowse SDK setting for data masking: it hides sensitive fields on the customer's page from agents, who see asterisks in place of the masked fields. The get-started guide in the Zoom plugin (anthropics/knowledge-work-plugins) gives an example that uses the mask type `custom_input`, a list of CSS selectors and an HTML attribute value:

```javascript
const settings = {
  piiMask: {
    maskType: 'custom_input',
    maskCssSelectors: '.sensitive-field, #ssn, #credit-card',
    maskHTMLAttributes: 'data-sensitive=true'
  }
};
```